No project names appear in a Claude Enterprise cost report grouped by project, only IDs such as `claude_proj_01KGp4eZNug9ri4kE35RSppq`. Getting the names takes a separate call to the Claude Enterprise Analytics API, made with the same Analytics API key used for the Usage and Cost Analytics API report. The start of the ID picks the endpoint: the example above begins with `claude_proj_`, so it goes with Get Chat Project Usage, while `chan_` IDs from the new projects experience go with Get Project Usage. Grouping by project is in beta.